**What the user may see when a mod's call is refused**

In an interactive Claude Code session on v2.1.304 or later, some refused mod calls can become visible to the person at the prompt. Say the user presses Esc to stop a turn, and a mod then uses `$.tool.call` to run Monitor, CronCreate, or Bash with `run_in_background: true`. The same holds if the mod uses `$.session.send` to reach an agent team teammate or a finished subagent. Those calls are refused until the user sends input, and the user can see a toast that reads `type a message to continue`.